**`skillListingBudgetFraction` in Claude Code**

`skillListingBudgetFraction` sets the share of the context window that Claude Code allows for the skill listing, the list of skills and descriptions Claude sees each turn. The value is a number greater than `0` and at most `1`. Its default, `0.01`, reserves 1% of the context window. The key is allowed in any settings file. Raising it keeps more skill descriptions visible, at the cost of more context per turn.

```json
{
  "skillListingBudgetFraction": 0.02
}
```